**I assume a market-data plugin like Equibles just hands Claude bare numbers, and I'd have to work out when they're from and where they came from. Is that right?**

Not according to its listing in the Claude marketplace. The description of Equibles, a plugin for stock research on live market data, ends with the phrase "every figure dated and sourced." The claim is that each number the plugin provides comes with a date and with an indication of its origin, whether the research concerns prices, options, financials, ownership, screens or valuations. Note whose statement this is: the promise to date and source every figure is made in the Equibles marketplace listing, as part of how the plugin describes itself.